**How do I tell whether my CLAUDE.md or an MCP server is what keeps getting my Claude Code requests flagged?**

Start a test session in safe mode:

```
claude --safe-mode
```

This flag disables your customizations, such as CLAUDE.md, skills, MCP servers, and hooks. It is the way to check whether those customizations trigger automatic model fallback, the behavior in which Claude Code re-runs a request on another model after a safety classifier flags it. Send the same request and see whether the switch still happens. Keep one limit in mind when you read the result: safe mode doesn't strip all workspace context. Git status and directory names are still included in the request.